**Screening for durable, well-financed businesses**

Five or more years of consistent revenue growth is the track record one Anthropic stock screen asks for. The same screen wants ROE (return on equity) over 15% and insider ownership over 5%, plus three tests without fixed numbers: a low debt/equity ratio, high free cash flow conversion, and margins that hold steady or expand. In the anthropics/financial-services repository, these criteria define the quality screen of the idea-generation skill.